**Q: Can several Ramp engineers work on the same Inspect session, and what happens when someone would rather go back to their own machine?**

They can share sessions. Ramp CTO Rahul Sengottuvelu said on Anthropic's "Office Hours with Boris Cherny" that with Inspect, Ramp's background agent, every PR (pull request) now comes with its own VM (virtual machine). The VM keeps running for a little while so people can take over sessions and collaborate. "It's all link based. It's all multiplayer," he said.

He acknowledged that people sometimes feel the urge to move back to local development. Ramp's response has been to try to give Inspect the additional tool, repo or dependency that lets them stay a bit further in the background. Sengottuvelu said Ramp has not fully finished that project.